The working copy under `/mnt/memory/` is the local version of a memory store in a Claude Managed Agents self-hosted session, and it is yours while the session lasts. Anthropic continues to host the store itself, with version history. The worker deletes the copy on teardown, but a killed worker leaves it behind. Permissions and isolation between sessions on a shared filesystem are your job. Only the Python, TypeScript and Go SDK worker mounts stores, and self-hosted sessions on Claude Platform on AWS or Claude Models on Google Cloud (Anthropic managed) cannot use them.